**Q: My coordinator in Claude Managed Agents went silent right after I cut off one of its subagents with `user.interrupt`. Did I break the session?**

More likely the coordinator is waiting for a report that won't come. In Claude Managed Agents (beta), a child thread sends the primary thread's agent a report when its turn ends. An interrupted child doesn't send that report, so nothing tells the waiting primary agent to continue.

While it waits on that child, the primary agent doesn't start another turn until something else reaches it. A report from a different thread will do it, and so will a `user.message` from your client. If no other subagent is still due to report, follow the interrupt with a `user.message`.